Claude Code self-hosted environments, which run sessions on an organization's own infrastructure, had a preview program, and Anthropic reported in August 2026 why participating organizations adopted them. It named a few key reasons: network access, customizability and compliance. Compliance here means that source code and build artifacts stay on infrastructure the organization controls.